**Whose retention controls apply to a Claude deployment?**

Finding the right data retention rules starts with identifying who processes the data. When Claude is reached through Claude Models on Google Cloud (Google managed) or Amazon Bedrock, that party is the cloud provider, and its retention and compliance documentation describes the controls. For requests made through Claude in Microsoft Foundry, Claude Platform on AWS, Claude Models on Google Cloud (Anthropic managed), or the Claude API at `api.anthropic.com`, the processor is Anthropic. Google Cloud appears in both groups, so the managed-by label decides the answer.